Hana, a product designer, has finished a long project and wants to clear out the working notes that Claude Duet kept. She opens her saved memory in Claude's Settings, reads through all of it, and can't find those notes anywhere.

They aren't there because the saved memory view excludes them. Hana is on the legacy memory experience, where saved memory is shown under Settings > Your Claude by selecting "Open" or "Manage" next to Claude's memory, or, in the older Settings layout, under Settings > Capabilities by clicking "View and manage memory." Neither route displays Claude Duet's working notes. To remove the notes, Hana deletes her Claude Duet data. The legacy experience can be recognized by Memory in Settings > Capabilities, or by a Generate memory from chat history setting in the updated layout.